Pavel's data-cleaning job was interrupted when an automatic resume failed, that is, the follow-up request meant to continue a turn that had stopped early. He is about to try again and wonders what is left over from the broken attempt.

The job uses a message thread, a beta feature of the Anthropic Python SDK that keeps the conversation on the server. After an automatic resume fails, or after its stream is left, the thread keeps that call's container. It also keeps the call's `system` and `tools` if that call created the thread.

When the call started that container, Pavel should use `thread.update()` before retrying to set `container` to `None`. If the container has skills, he sets it to just `{"skills": [...]}` instead. The retry starts the call over, so output is billed again and tools can run again.